**Shape of a custom content document block**

A custom content document for Claude API citations is a document block whose `source` has the type `"content"`. The source holds a `content` list of text blocks, which are the chunks that Claude can cite. The block also carries a `title` and turns citations on with `"citations": {"enabled": True}`. In Python, with `body` holding the text and `title` holding the document's name:

```python
{
    "type": "document",
    "source": {"type": "content", "content": [{"type": "text", "text": body}]},
    "title": title,
    "citations": {"enabled": True},
}
```